`chronograph-lp-analyst` is the orchestrator in Chronograph LP, a Claude marketplace plugin for private capital limited partner (LP) teams. It handles LP portfolio analysis end to end. Its coverage spans cashflow forecasting, commitment pacing, look-through exposure scans and GP-meeting prep, where GP refers to the fund manager. All of this analysis comes from permissioned Chronograph data.